**A new name is the strict route for a reworded tool**

Imagine a search tool whose description is reworded halfway through a conversation with Claude Fable 5.1. Overwriting the definition invalidates earlier reasoning, because preserved thinking records the tool set behind every thinking block. Announcing the change under the same name is not possible with the `mid-conversation-tool-changes-2026-07-01` beta, as its additions only refer to a tool, and connectors that re-list different tools after reconnecting hit the same gap. The append-only sequence treats the revision as another tool: a fresh name declared with `defer_loading: true`, a `tool_addition` for it, and a `tool_removal` for the previous name.